Reasoning that costs more than a workload warrants cannot be trimmed with the Claude API's `max_tokens` cap, which truncates output that the model has not finished. Shorter reasoning comes from lowering the effort parameter, set as `output_config.effort` where the model supports it. For a Claude model whose thinking is always on, this setting is the primary way to manage what thinking costs. It trades capability for cost, so changes belong on an eval.